"We never hit the limit, so why would we shorten anything?" asks the developer of an interior-design chat. Her clients' threads still fit in the context window, yet late in a long project the suggestions are noticeably worse than they were early on.

Fitting is only one reason to summarize. As a conversation grows, response quality degrades, and compaction addresses that by replacing older content with a concise summary so the active context stays small. Threshold compaction, a beta feature of the Claude Messages API, does this automatically at a token count she chooses. In Python, with the beta header `compact-2026-01-12`:

```python
context_management={"edits": [{
    "type": "compact_20260112",
    "trigger": {"type": "input_tokens", "value": 60000},
}]}
```

The trigger defaults to 150,000 input tokens and accepts no value below 50,000.